Each cloud secret manager has its own way of saying where secrets are held, and a self-hosted Claude Managed Agents server has one required setting per cloud for it. A key vault URL like `https://my-vault.vault.azure.net` goes in `secret_store.vault_url`, for `azure_key_vault` only. The AWS Region goes in `secret_store.region`, for `aws_secrets_manager` only. The Google Cloud project ID goes in `secret_store.project`, for `gcp_secret_manager` only. Which of the three applies follows from the store named in `secret_store.type`.